**`client.beta.messages.count_tokens` with a compaction edit (Python)**

In the Anthropic Python SDK, `client.beta.messages.count_tokens` accepts the beta header and `context_management` edit for threshold compaction, the beta Claude API feature that automatically summarizes older context. The response carries two numbers: `input_tokens` is the current count, and `context_management.original_input_tokens` is the original count.

```python
client = anthropic.Anthropic()
messages = [{"role": "user", "content": "Help me build a website"}]
count_response = client.beta.messages.count_tokens(
    betas=["compact-2026-01-12"],
    model="claude-opus-5-6",
    messages=messages,
    context_management={"edits": [{"type": "compact_20260112"}]},
)

print(f"Current tokens: {count_response.input_tokens}")
print(f"Original tokens: {count_response.context_management.original_input_tokens}")
```